**Q: If I connect my Bajaj Finance account to Claude and it tells me an EMI is coming up, can I just say "go ahead and pay it"?**

No. The Bajaj Finance connector for Claude is read-only, meaning that it retrieves your information but does not act on your account. Its Claude marketplace listing names three things it never does on your behalf: make payments, change your account, or submit applications. So the connector can show you an upcoming EMI (equated monthly instalment), your outstanding dues, Flexi loan withdrawal limits or your EMI Network Card limit, and it can answer questions about Bajaj Finance products and eligibility, but paying the instalment is not something it will do.